# Rollout note for Owners: offering a connector on Claude Team or Enterprise

This note is for an organization Owner on a Claude Team or Enterprise plan who wants colleagues to use a connector from the Connectors directory. A connector links Claude to an outside service such as an issue tracker or a document store.

**Your part comes first.** On these plans the Owner adds a connector for the organization, and members then connect with their own accounts. Open the connector's page in the directory and select **Connect for your team** or **Make available to org members**. On a page that has an **Admin** menu, look for the option in that menu. The connector is then added for everyone in the organization.

**Connect yourself as a separate step.** After adding the connector, link your own account with **Connect to Claude** or **Add**, depending on which one the page shows.

**What to tell members.** They start from the same **Connect to Claude** or **Add** button on the connector's page. Some connectors ask for details before going further, for example a server URL or the region the account is hosted in, so it helps to have those ready.

Sign-in looks slightly different by platform. On claude.ai, the service's sign-in page loads in the same browser tab. From the Claude desktop app, it opens in the person's browser. In both cases the person signs in, reviews the access Claude is asking for, and approves it. If the connector does not use sign-in, there is no page to visit, and selecting the button connects it immediately.